Clustering multiome cells on RNA and ATAC information together means computing neighbors on the joint latent space. The MultiVI reference in Anthropic's bio-research plugin (scvi-tools skill) passes `use_rep="X_MultiVI"` to `sc.pp.neighbors`, then computes a UMAP and runs `sc.tl.leiden` with `resolution=1.0`. The `X_MultiVI` entry in `mdata.obsm` must be filled first, from the trained MultiVI model's `get_latent_representation()` method.

```python
mdata.obsm["X_MultiVI"] = model.get_latent_representation()
sc.pp.neighbors(mdata, use_rep="X_MultiVI")
sc.tl.umap(mdata)
sc.tl.leiden(mdata, resolution=1.0)
sc.pl.umap(mdata, color=['leiden', 'batch'], ncols=2)
```